Thriller authors use a drafting app to brainstorm plots involving heists and sabotage. Once in a while the app, running on Claude Haiku 5.5, fails to give a usable reply, and its code treats the response like any other. The developer assumed that the platform would pass a declined request to another model by itself.

Claude Haiku 5.5 has safety classifiers, checks that can stop a response. When they do, the response carries `stop_reason: "refusal"`, where `stop_reason` is the field that says why the response ended. There is no server-side fallback for Claude Haiku 5.5, so the Claude API does not reroute the request to a different model.

The handling belongs in the app. The developer checks `stop_reason` on every response, and when the value is `"refusal"` the app shows the author a clear message instead of displaying the result as a normal draft.